**Two teammates quote different counts for async tools models on Microsoft Foundry. One says 14, the other 7. Who's wrong?**

Neither. They're describing different hosting options. Async tools, which let an application leave a slow tool call running while Claude continues on the Messages API, have two model lists on Microsoft Foundry.

Hosted on Anthropic, Foundry supports the same 14 models as the Claude API. Hosted on Azure, it lists 7:

- Claude Opus 5.5, Claude Opus 5 and Claude Opus 4.8
- Claude Sonnet 5.6, Claude Sonnet 5.5 and Claude Sonnet 5
- Claude Haiku 5.5

The other seven, which are the three Claude Fable models, the three Claude Mythos models and Claude Opus 5.6, are listed only for the Anthropic-hosted option. Find out which hosting your deployment uses before picking a model.